If an agent's output contains the same tag more than once, the Claude Cookbook tool evaluation notebook from September 10, 2025 (Python, `claude-sonnet-4-6`) keeps only the last occurrence, trimmed of whitespace. A missing tag yields `None`. The search is `re.findall(rf"<{tag}>(.*?)</{tag}>", text, re.DOTALL)`, and it runs once for each of the three sections the agent writes:

```python
response, summary, feedback = (
    _extract_xml_content(response, tag) for tag in ["response", "summary", "feedback"]
)
```

`_extract_xml_content` wraps that search, and it is defined within the function `evaluate_single_task`.